**Design note: webhook-driven wake for a self-hosted Managed Agents worker in Go**

A Go service that runs tools for a Claude Managed Agents self-hosted sandbox does not need a worker that polls all the time. It can wait for the `session.status_run_started` webhook and process the environment's work queue only then.

The Go SDK has no `RunOne` helper that claims and services an item in one call. The design therefore uses two parts: a work poller that claims items and a worker that handles them. The snippets below list field names in shorthand, so a field shown without a value takes your own environment ID or environment key.

```go
environments.NewWorkPoller(ctx, client, environments.WorkPollerOptions{EnvironmentID, EnvironmentKey, BlockMs: param.Null[int64](), ReclaimOlderThanMs: param.NewOpt[int64](2000), Drain: true, AutoStop: param.NewOpt(false)})
```

`BlockMs: param.Null[int64]()` is the Go spelling of non-blocking polling, and `Drain: true` ends polling at an empty queue. For each item that `poller.Next()` produces, the service calls:

```go
worker.HandleItem(ctx, environments.HandleItemOptions{WorkID: item.ID, EnvironmentID: item.EnvironmentID, SessionID: item.Data.ID, EnvironmentKey, WorkSecret: item.Secret})
```

`WorkSecret: item.Secret` is always included. It is the per-session credential that allows the worker to mount memory stores, and omitting it causes a claim-time failure for any session that has them.

The loop runs in a goroutine whose context comes from `context.Background()`. The HTTP handler acknowledges the webhook and returns while the goroutine continues. Shutdown logic must keep the process up until the goroutine has finished draining.